**How an AQUA project gets its subagents**

A project that follows the Aqua plugin's workflow receives its subagents in `.claude/agents`. They form a small team in which every agent is designed with a single job, along with the skills it uses and the tools it is allowed to touch. Designing that team and writing it out is stage 5 of AQUA (AI-powered Quality & Unified Application Engineering), and this Claude marketplace plugin assigns the stage to `aqua-agents`.